A Zoom User OAuth app, the kind that acts on behalf of individual users, is created in the Zoom App Marketplace. The Zoom plugin's Authentication Guide treats this as Step 1 of the User OAuth 2.0 setup: go to the Marketplace, click **Develop** → **Build App**, and select **OAuth**. The developer then configures three things, namely the redirect URI or URIs, the required scopes, and the app information.